**Decision guide: remove Claude Code managed settings, or keep them beside the Enterprise Admin Console?**

Managed settings are the Claude Code policy on a developer's computer, delivered as `managed-settings.json`, an MDM profile, or a registry policy. The Enterprise Admin Console replaces most of them for Claude Code in the terminal and in VS Code. Ask these questions before removing yours. A "yes" that you can't give up means you need managed settings on the computer, kept beside the console.

**Must developers sign in to your organization?** The console can't require it. Its settings apply only while a developer is signed in, and a sign-in lasts up to about a month, whereas a managed settings file covers every session on the computer. With no file, a developer can choose another organization or skip the sign-in. The cost is significant: the file that requires the sign-in also stops Claude Desktop from working on that computer.

**Do you install plugins or MCP servers for developers?** The console can't install either in the terminal.

**Do you rely on allow rules (`permissions.allow`), a default permission mode, `agent`, or `skillOverrides`?** None of these can be set from the console. The values on the computer stay in force after the sign-in, and this requires Claude Code 2.1.337 or later.

**Do you set `requiredMinimumVersion`, `cleanupPeriodDays`, or `allowedProviders`?** The console has no place for them. Pasting them into the JSON on its **Claude Code** page doesn't help, because Claude Code ignores anything that isn't on that JSON's list of supported settings.

If every answer is "no", and you also don't depend on `allowManagedPermissionRulesOnly`, `sandbox.filesystem.allowManagedReadPathsOnly`, or `autoMode` deny rules, which Claude Code ignores in the JSON, nothing in this guide requires you to keep managed settings.